**Where does web search work with Claude Mythos Preview?**

*Web search is listed for several platforms. I figured Claude Mythos Preview gets it on all of them. Correct?*

Claude Mythos Preview (`claude-mythos-preview`) has its own, shorter platform list. For this model, the web search tool is supported on three platforms:

- the Claude API
- Claude Models on Google Cloud (Google managed)
- Microsoft Foundry

The tool in general is also offered on Claude Platform on AWS and Claude Models on Google Cloud (Anthropic managed), but those two aren't named for Mythos Preview. Keep the tool version in mind as well: the Google managed offering provides only basic search, `web_search_20250305`, without the dynamic filtering that trims results through code.